**The 100-workspace limit in Claude Console**

The 100-workspace limit caps how many workspaces a Claude Console organization can have. A workspace partitions API keys, spend limits, rate limits and usage reporting within the organization. Archived workspaces are excluded from the count. Archiving, available in the Admin API and in the Python SDK (`anthropic>=1.1.0`) as `client.beta.organization.workspaces.archive(workspace.id)`, is permanent and revokes every API key in the workspace.